**Worked example: a skill and the Store Operations group**

Suppose Mila, a member of a Claude Enterprise organization, owns a skill and wants to share it with a group called Store Operations. Sharing projects with groups was already available on Claude Enterprise when Anthropic extended group sharing to skills in a beta announced on August 13, 2026. Several conditions decide whether her share works and whom it reaches.

*Mila cannot find the group.* Groups are visible only to admins unless that default is changed. An admin opens Store Operations in Organization settings > Groups and decides who can discover the group, share with it, and see its members.

*Mila is allowed to share with the group but cannot share the skill.* Skills need a second setting. An admin has to turn on "Share with groups" in Organization settings > Plugins & skills. If her organization uses custom roles, Mila's role must allow it as well.

*A new colleague joins Store Operations after the share.* Store Operations is one of the groups her organization already uses, and access tracks its membership as that membership changes. The colleague gains access by becoming a direct member, and someone who leaves the group no longer has access through it.

*A team sits inside Store Operations as a nested group.* Suppose the organization's identity provider lists a smaller group within Store Operations. Nested groups from the identity provider are ignored, because only direct members count. People who belong only to the inner group do not receive the skill through this share.